**Q: Planning a sprint for Agent Skill work. Do we budget time for an eval harness, or does one come with Skills?**

Budget the time. At present there is no built-in way to run Agent Skill evaluations, and you can create your own evaluation system to fill that role. The work matters because evaluations are your source of truth for measuring a Skill's effectiveness. In the recommended process, you build three scenarios around gaps that Claude showed without the Skill, measure a baseline without the Skill, write minimal instructions, and then run the evaluations and compare against the baseline while refining. Running those scenarios is the part your own system has to handle.